**Q: A colleague told me Zoom accepts exactly one PKCE challenge method, the hashed one. Is that accurate?**

Not according to the Zoom plugin's PKCE guide in Anthropic's knowledge-work-plugins repository, which says Zoom supports two `code_challenge_method` values. With `S256`, the challenge is a SHA256 hash of the `code_verifier` (the app's random secret); the guide recommends it and lists it as supported by all OAuth 2.0 servers. With `plain`, the verifier is sent as-is with no hash, which the guide rates as weaker and marks for legacy support only. In practice your colleague's habit is the right one, because the guide says to always use S256 and avoid plain:

```javascript
authURL.searchParams.set('code_challenge_method', 'S256');
```